A small team running a coding bootcamp portal in PHP needs one fixed definition of its programming helper: what it is called, which model it runs on and how it is instructed. Those settings are currently scattered across config files.

In Claude Managed Agents (beta), that definition is an agent. The PHP SDK (1.0.0 or later) creates it with named arguments:

```php
use Anthropic\Beta\Agents\BetaManagedAgentsAgentToolset20260401Params;
use Anthropic\Beta\Agents\BetaManagedAgentsWebFetchToolConfigParams;
use Anthropic\Beta\Agents\BetaManagedAgentsWebSearchToolConfigParams;

$agent = $client->beta->agents->create(
    name: 'Coding Assistant',
    model: 'claude-opus-5-6',
    system: 'You are a helpful coding assistant.',
    tools: [
        BetaManagedAgentsAgentToolset20260401Params::with(
            configs: [
                BetaManagedAgentsWebFetchToolConfigParams::with(enabled: false),
                BetaManagedAgentsWebSearchToolConfigParams::with(enabled: false),
            ],
        ),
    ],
);
echo "{$agent->id} v{$agent->version}\n";
```

The returned object exposes `id` and `version`. The team saves the `id` because agents are persistent and every session refers to one. The `version` is passed along when starting a session against that version or when updating the agent.